**Where to learn Claude for daily work**

Someone who wants to go from a first message to using Claude in an ordinary workday has several things to pick up: how to hold a first conversation, how to prompt well, how projects, artifacts, and skills are used, and how to work with connected tools. Claude Academy covers that path, in that order, in a single course. Its name is Claude 101.